To show where something comes from and where it ends up, a Sankey diagram draws flows as bands whose width matches their amounts. A big amount gets a wide band and a small amount gets a narrow one. The Claude marketplace on claude.com lists a plugin built for producing this kind of diagram: it comes from the developer Pagespool and is called Sankey Diagram Maker.